A developer who wants several messages and an outcome definition delivered to a new session, in a set sequence, can include them in the create request itself in Claude Managed Agents (beta). The limits are a ceiling of 50 events and only two permitted types: `user.define_outcome` and `user.message`. Processing follows list order. The optional array for this purpose is `initial_events`, which appears as `InitialEvents` in the Go and C# SDKs and as `initialEvents` in the PHP and Java SDKs.